Preparing a briefing for his board, a chief technology officer needs a real example of how far AI assistance has spread inside one engineering organization. He wants a figure for production work. Datadog supplies one. According to Michael Segner's claude.com article of July 21, 2026, "How Datadog built a 'universal machine tool' for Claude Code," all of Datadog's engineers used AI coding tools for production code, and Claude Code drove at least two-thirds of that use.

He should quote the two numbers separately. "All" refers to the engineers using AI coding tools of any kind. "At least two-thirds" is a lower bound on Claude Code's share of that AI tool use. With Claude Code, the engineers generated personalized flows in their software development lifecycle.